**Custom roles for Claude Security**

Custom roles let admins roll Claude Security out to more teams. With them, an admin decides which RBAC (role-based access control) roles can create Projects and who can view, triage, or manage all Projects. A Project is the group of up to eight repositories that Claude scans, and it is the unit of access control and billing. Claude Security finds vulnerabilities in code and is in beta for Claude Enterprise accounts.